**Handling high-volume, repetitive Claude traffic from a Google Cloud project**

Workloads that send many requests or reuse the same prompt content have several features to work with. Reused content can be cached automatically or at explicit cache breakpoints, for the default 5 minutes or for 1 hour, and cache diagnostics are provided; the price of a cache read differs by model. Large sets of requests can go through batch processing. Token counting and fast mode are offered as well. A Google Cloud customer gets these through Claude Models on Google Cloud (Anthropic managed), the Anthropic-operated Claude API.